**`user_profile_efs_program`**

`user_profile_efs_program` is the name under which the Claude Platform API reference describes, on `user_profiles`, the `programs.efs` object of a user profile. The object reports a customer's Enterprise Frontier Safeguards (EFS) standing at two levels. Its `status` is `pending`, `active`, or `rejected`. Its `features` object says what the approval covers, and each feature's own `status` is `active` or `inactive`. An approved profile shows:

```json
{
  "status": "active",
  "features": {
    "data_retention_exemption": { "status": "active" },
    "cmek": { "status": "active" },
    "storage": { "status": "active" },
    "human_review_exemption": { "status": "active" }
  }
}
```